**Q: When I'm reading logs from our Claude Enterprise group automation, how do I recognize a group ID versus a role ID?**

The example 200 response for the Claude API's `POST /v1/organizations/rbac_groups` endpoint shows both kinds. The group's `id` looks like `rbac_group_012rppKaSVsmTo6NqRDXQXNF`, and an attached role listed in `role_ids` looks like `rbac_role_016J8xVtKpDq3Wy9ZmN2hR4s`:

```json
{
  "id": "rbac_group_012rppKaSVsmTo6NqRDXQXNF",
  "role_ids": [
    "rbac_role_016J8xVtKpDq3Wy9ZmN2hR4s"
  ]
}
```

In that example the group ID begins with `rbac_group_` and the role ID begins with `rbac_role_`. Both are strings. The RBAC Groups API that returns them is available only to Claude Enterprise organizations.